A network administrator, Deshawn, blocks outbound traffic by default. He has been asked which connections to open so that the self-hosted Agent Proxy for Claude Code can use its Google Cloud identity, and whether Private Google Access is enough.

The proxy makes these connections for that identity:

- **Metadata server**: reached over plain HTTP
- **Secret Manager**: `secretmanager.googleapis.com`, over HTTPS
- **Token hosts**: the hosts that the proxy's credential file names, over HTTPS, such as `oauth2.googleapis.com`, `sts.googleapis.com`, and `iamcredentials.googleapis.com`

A rule that permits only HTTPS would therefore miss the metadata server. If the proxy uses a credential file, Deshawn checks it to see which token hosts it names. These calls work through Private Google Access, so he can keep using it for the proxy's machine.